An organization directs its members' Claude Desktop apps to an inference provider and applies desktop policies to them through its Claude Desktop deployment configuration. An administrator creates this configuration or replaces it. Either action produces an entry in the activity feed of Anthropic's Compliance API (`GET /v1/compliance/activities`). The entry is a `ClaudeDesktopDeploymentConfigurationUpdated` object, and its `type` is `claude_desktop_deployment_configuration_updated`.